Model-free steps are the parts of a Claude API agent's work that application code can complete without help. Three examples are converting data from one format to another, looking up a value by its key, and doing arithmetic. Each model call pays its own time to first token, so sending such a step through Claude adds a wait and returns nothing the code could not produce. Moving these steps into the application lowers the number of calls, which is often the dominant latency term for a multi-turn agent.